# How to Run /capacity-plan in the Operations Plugin

The capacity-plan skill, part of the Operations plugin in Anthropic's knowledge-work-plugins repository, produces a capacity plan from workload analysis and utilization forecasting. These steps prepare and run it.

**1. Install the plugin.**

```bash
claude plugin marketplace add anthropics/knowledge-work-plugins
claude plugin install operations@knowledge-work-plugins
```

**2. Gather the four inputs the skill asks for.** It wants team size and roles, the current workload (uploaded from a project tracker or described in words), the work coming next quarter, and constraints such as budget, hiring timeline and skill requirements.

**3. Count every kind of work.** The skill advises listing BAU (business-as-usual) work, projects, support and meetings, because people aren't 100% available for project work.

**4. Invoke the command.** Type `/capacity-plan` followed by the team or project scope.

**5. Let connected tools supply data where they exist.** With a project tracker connected, the skill tells Claude to pull current workload and ticket assignments automatically and to show each person's upcoming sprint or quarter commitments. With a calendar connected, it tells Claude to account for PTO (paid time off), holidays and recurring meeting load, and to calculate the hours each person actually has available.

**6. Check the buffer.** The skill recommends targeting 80% utilization, on the grounds that 100% leaves no room for surprises.

**7. Schedule a review.** Capacity plans go stale fast, so the skill suggests revisiting them monthly.